Systems reachable per customer and time to first data from an unsupported system are the measures for a utility whose job is to extend the reach of all the other skills in Anthropic's Claude for Manufacturing plugin. It was deliberately left outside the plugin's five named chains, a position it shares with the `onboarding` skill. That utility is the `custom-connector` skill.